**`MessageStream` and `BetaMessageStream`**

`MessageStream` and `BetaMessageStream` are the stream accumulators in anthropics/anthropic-sdk-typescript, and the two classes are parallel. The repository's CLAUDE.md lists two common mistakes that involve them. One is dropping a new `message_delta` field. The other is fixing one stream and leaving the other unfixed. The guide adds that a stream error is to be reported only through `#handleError`.